**Q: How do I stop a Helm-installed Claude Enterprise MCP tunnel stack? Just `helm uninstall`?**

The uninstall comes last. Scale the deployment to zero replicas, wait for the gateway pods to be deleted, and let the uninstall run only after the wait succeeds:

```bash
kubectl -n mcp-tunnel scale deployment/mcp-tunnel --replicas=0
kubectl -n mcp-tunnel wait --for=delete pod --timeout=330s \
  -l app.kubernetes.io/instance=mcp-tunnel,app.kubernetes.io/component=gateway &&
  helm uninstall mcp-tunnel -n mcp-tunnel
```

The wait allows 330 seconds. Should it time out, run `kubectl -n mcp-tunnel get pods` and look for a stuck pod before you repeat the commands. These commands assume the install name `mcp-tunnel`, so substitute your own name if it differs. Repeat them for every install, in that install's cluster context.